A visual asset audit in Claude Cowork takes two inputs: your assets folder and your brand guidelines. You point Claude at both. The output is a categorized list of violations, and each violation carries its own confidence rating. In this task, Claude Opus 5.5 reads the image exports at high resolution to find off-brand colors, outdated logos, and missing legal copy.